`networking.allowed_hosts` on a Claude Managed Agents `environment_variable` vault credential controls which requests use the secret, not which requests are allowed. Reachability is a second layer, set on the environment that the session runs in: its networking must be `unrestricted`, or the host must appear in the environment's own `allowed_hosts`. Both layers are required, and a domain missing from either one makes the secret-substituted request fail.